Ignore AI, or prepare students for it and teach faculty to use it effectively: those are the two options open to an educational institution, in one university leader's argument. He favors the second because he expects AI to be a life skill and not only a career skill. His optimism came from conversations with psychologists, education PhDs and people who have studied cognitive behavior, though he granted that real risks need guidelines and guardrails. The argument belongs to Jeff Rubin, Syracuse University's Chief Digital Officer, in Anthropic's Q&A on its Claude rollout.